**Summaries by default, depth on request**

People chatting with an assistant over several turns can be given a high-level summary first and a detailed explanation only when they specifically ask for one. Short disclaimers leave most of each reply for the actual answer. The prompt text below requests all of this from Claude Opus 5, and it serves as the example conciseness instruction for user-facing multi-turn products built on that model:

```text
Keep responses focused, brief, and concise. Keep disclaimers and caveats short, and spend most of the response on the main answer. When asked to explain something, give a high-level summary unless an in-depth explanation is specifically requested.
```